**Knowing when an attachment listing is finished**

A Claude Compliance API response that ends like this has no more claude.ai project attachments to fetch:

```json
{"has_more": false, "next_page": null}
```

Until `has_more` turns `false`, the caller passes each `next_page` value back as the `page` parameter, even after a page with few entries or none. The loop starts from this request, made with a Claude Enterprise Compliance Access Key that has `read:compliance_user_data`:

```bash
curl --fail-with-body -sS -G \
  "https://api.anthropic.com/v1/compliance/apps/projects/claude_proj_01KGp4eZNug9ri4kE35RSppq/attachments" \
  -H "x-api-key: $ANTHROPIC_COMPLIANCE_ACCESS_KEY" \
  -H "anthropic-version: 2026-10-21"
```

The endpoint is List project attachments.